Keeping track of what Claude asked for, across tabs and across login, is the connector's job when people sign up with Claude (a Beta Service). A fresh random value, passed along in each page, tells one open tab's flow from another's. Under that value the browser session holds Claude's validated request plus the time it was stored, and a server that starts a new session at login must carry the request over. The validating and storing make up the first step of handling the request, "Save Claude's request".